**Suppose my agent clobbers a local file belonging to a `read_only` memory store early in a session. What will it read later on? This is Claude Managed Agents with a self-hosted sandbox.**

It reads the clobbered version. With self-hosted sandboxes (beta), the worker does not restore a locally changed file on its own, so later tool calls see the altered content for as long as the worker serves that session. There is one exception: if that file receives a new version in the hosted store during that time, the worker's next sync overwrites the local file with it.

To prevent local changes in the first place, disable the `bash` tool for that agent. Also give it no custom tools or MCP servers that write to the sandbox's filesystem.